**Max effort with thinking off: allowed?**

*Config question for Claude Opus 5. A teammate wants `output_config.effort` at `max` for quality, and I want `thinking: { type: "disabled" }` so we get plain answers. Can we both win?*

Not on the same request. Claude Opus 5 accepts `thinking: { type: "disabled" }` only when effort is `high` or lower. Pair it with `xhigh` or `max` and the Claude API responds with a 400.

Pick one per call. For thinking off, keep effort at `high`, which is the Claude Opus 5 default, or below. For `xhigh` or `max`, leave thinking on by omitting `thinking` or sending `{ type: "adaptive" }`. Be aware when upgrading that Claude Opus 5.5 and Claude Opus 5.6 reject `disabled` at every effort level.